Rafael runs a nightly Claude Code job that audits a codebase. The main session hands work to subagents, which are helper agents with their own system prompts, and their reports often leave out where each finding lives.

The `--append-subagent-system-prompt` flag adds his text to the end of every subagent's system prompt, including subagents nested inside other subagents:

```bash
claude -p --append-subagent-system-prompt "Cite file paths in every answer" "query"
```

One kind of subagent is excluded: a forked subagent reuses the conversation's own prompt, so it doesn't receive the appended text. The flag applies only in non-interactive mode with `-p`, which fits Rafael's scheduled job, and it needs Claude Code v2.1.205 or later.